The orchestrator, used for on-demand runners, has its own network rules in a Claude Code self-hosted Agent Proxy setup (public beta). Outbound, allow the Anthropic API on port 443, DNS, and what your platform needs to start runners. Block other destinations if you limit its egress. Inbound, allow probes and monitoring on its health port, which is 8080 unless you set `--health-port`, and block other inbound traffic.